Error-handling code for the Claude API often assumes that a particular error type always arises in the same circumstances. Anthropic reserves the right to change the conditions for specific error types without a version change. A `switch` over streaming event types has a similar weak spot, since new variants can be added to enum-like output values. A client therefore benefits from a fallback branch for values it does not recognize, even when it never alters its `anthropic-version` header.